**Cowork: what it is and where it runs**

Cowork is a workspace inside Claude, Anthropic's assistant. It is available in the Claude Desktop app. Through remote sessions, Cowork also runs on the web and on mobile. Before counting on web or mobile access, check whether remote sessions are available for your plan, since they are how Cowork reaches those two platforms.